`stream.Current()` returns the event for the present pass of a plain streaming loop in the Claude API Go SDK, where `stream` comes from `client.Messages.NewStreaming`. A type switch on `event.AsAny()` reveals the event's concrete type. When that type is `anthropic.ContentBlockDeltaEvent`, the delta it contains is still unidentified, and a second switch on `eventVariant.Delta.AsAny()` determines what kind of delta it is.

```go
event := stream.Current()
switch eventVariant := event.AsAny().(type) {
case anthropic.ContentBlockDeltaEvent:
    switch deltaVariant := eventVariant.Delta.AsAny().(type) {
    case anthropic.TextDelta:
        fmt.Print(deltaVariant.Text)
    }
}
```